**New Claude models seem to reach our Bedrock setup on their own timetable. Is there an AWS route that gets them sooner?**

Yes: Claude Platform on AWS, the offering that Anthropic operates and that you reach through your AWS account. On Amazon Bedrock, availability follows the Amazon Bedrock release schedule. After you migrate to Claude Platform on AWS, new models and features typically arrive the same day as on the Claude API. You also get more of the Claude API's beta features, which you turn on by sending the `anthropic-beta` request header.

Keep two qualifiers in mind. Same-day access is typical rather than guaranteed, and both benefits are subject to the feature limitations documented for Claude Platform on AWS. Check those limitations for any specific feature that your migration plan depends on.